Having approved a drafted reply, two labels and a closure, a Claude Cookbooks maintainer wants to know precisely what will run against GitHub next.

The last step of the review-issue command in anthropics/claude-cookbooks (`.claude/commands/review-issue.md`) acts on that approval through the GitHub CLI, `gh`. `$ARGUMENTS` is the issue number, and every call carries `--repo anthropics/claude-cookbooks`.

To post a comment:

```bash
gh issue comment $ARGUMENTS --repo anthropics/claude-cookbooks --body "YOUR_RESPONSE"
```

To add labels:

```bash
gh issue edit $ARGUMENTS --repo anthropics/claude-cookbooks --add-label "label1,label2"
```

To close the issue, with a reason or with a comment:

```bash
gh issue close $ARGUMENTS --repo anthropics/claude-cookbooks --reason "not planned"
gh issue close $ARGUMENTS --repo anthropics/claude-cookbooks --comment "Closing because..."
```

The two close commands are alternatives: one records "not planned" as the reason, and the other leaves an explanatory comment. Labels go through `gh issue edit` as a comma-separated list. Which calls run depends on what the maintainer approved.